Late in a long session, a recruiting assistant asks the Claude Messages API to shorten the history and gets a 400 error: `` `compaction` cannot be used with a running or late `tool_result` ``. Some candidate searches in that history had answered "still running" before delivering output.

Those are async tool calls. The `compaction` parameter, which belongs to compaction on demand, is refused while `messages` hold a running or late result, even after every call has ended. Leave the parameter out, then look in `messages` for a `compaction` block returned by compaction on demand.

With no such block, use compaction at a token threshold, a `context_management` edit that works with async tools. With such a block, the threshold method is rejected too. Turn the async calls into ordinary calls with one final result each, and the `compaction` parameter becomes usable again. Those edits invalidate the prompt cache from the first edited message on.